Three treatments are possible for a built-in tool's calls in Claude Managed Agents (beta): the server can evaluate each call, confirmation can be required, or the calls can run with no confirmation. The choice can be made tool by tool, so `write` and `glob` can differ. Each entry in the `configs` array of `agent_toolset_20260401` can carry the field that selects it, `permission_policy`, known as `PermissionPolicy` in C# and Go and as `permissionPolicy` in Java and PHP.